**Why a backup model never gets tried**

A backup model listed in Claude Code settings can go unused for two reasons. First, a higher-precedence file may define its own chain, which replaces the lower one completely: a user file's `["claude-haiku-4-5"]` disappears when the project file sets `["claude-sonnet-5"]`. Second, entries beyond the limit of three distinct allowed models are ignored. Both rules belong to `fallbackModel`, which, unlike most array settings in Claude Code, is never combined across files.